A new hire on a platform team is following a colleague's old setup notes for Anthropic's example agent server. One step creates the agent's sandbox with a single command that carries its configuration inline, yet the current project contains no such command, and he cannot tell what replaced it.

The notes describe the old `cma-mcp` version of the Managed Agents MCP server from anthropics/claude-cookbooks. In Claude Managed Agents, an environment is the sandbox that is defined once and in which agents run. In the version now in anthropics/claude-quickstarts, at `managed-agents/mcp-server-typescript`, the environment is defined in the file `environment.yaml` and created with the `ant` CLI. The inline `--config` command is gone.

He should drop that step from the notes, look to `environment.yaml` for the environment's definition, and use the `ant` CLI to create the environment.